An embroidery shop wants Claude to load designs into the desktop program that controls its machines. Sketching the request, the developer pauses over three questions: what to call the tool, where to state the screen's width and height, and how to forbid actions the job never needs.

For the computer use tool on Claude Platform, the `tools` array is this short:

```json
{
  "tools": [{ "type": "computer_toolset_20260801" }]
}
```

The first two questions disappear. The toolset entry takes no `name`, and it takes no display dimensions either. Coordinates are expressed in the pixel space of the screenshots that the shop's application returns, so the images themselves define the coordinate system.

The third question is answered by the entry's `configs` field, which is where individual actions are turned off.